# Worked example: resolving audience clashes for Claude Tag authorization servers

Priya, an organization Owner, is adding authorization servers on Claude Tag's **Federated agent access** page. Each server has an audience, the value in the token that names the server. The **Issuer URL** field sets it, and an empty field makes the token endpoint the audience.

**A clash with another server.** A server named Billing is already connected with the **Issuer URL** `https://auth.example.com`. Priya connects a second server on the same host, Reports, and enters that same issuer. The **Connect an authorization server** dialog responds, "That address is already a connected authorization server's audience. Enter this server's own issuer URL."

Sharing is refused because a token minted for Billing would be valid at Reports, and the reverse. The comparison uses the new **Issuer URL**, or the new token endpoint when the field is empty, against other connected servers' audiences and token endpoints.

Priya looks up the issuer identifier each server publishes. Had Reports published a different one, entering it would have been the fix. Here `https://auth.example.com` belongs to Reports, and Billing was given it by mistake. She removes Billing, connects it again with its own issuer URL instead of the old audience, and then connects Reports.

**A clash with a gateway.** Her next server has the token endpoint `https://api.example.com/oauth2/token` and the issuer `https://api.example.com`. The dialog shows "That address is already connected as a gateway. Enter your authorization server's own addresses, or remove the gateway first." A gateway in one of her bundles uses that address. The gateway is no longer needed, so she removes it in two steps. She deletes its connection from its bundle, then clicks **Remove** in its row of the **Gateways** table. The address is now available for the server.